According to `quality-management.md`, a rest-api skill reference in the Zoom plugin of Anthropic's knowledge-work-plugins repository, its endpoint methods and paths are generated from the official Zoom API Hub `paths` object. The file states that it is meant for endpoint discovery and inventory. It points readers to the skill's `../examples/` folder for orchestration patterns and says that folder is not the canonical source of path names.